The web search tool, which gives Claude real-time web content with citations, is available on all models on three platforms through both the Messages API and Managed Agents. Those platforms are the Claude API, Claude Platform on AWS, and Claude Models on Google Cloud (Anthropic managed).